Weather lookups from forty turns ago rarely matter to a trip-planning agent that has moved on to booking. On the Claude API, such outdated tool outputs can be taken out of the transcript without losing the conversation structure, and stale thinking blocks can be cleared as well. The beta feature that does this is context editing. Be clear about the trade before choosing it: cleared content is removed outright and is not replaced. If you want the earlier material summarized, the feature to use is compaction.